**Train the Trainer courses are usually a multi-day commitment. Is the pK-12 one on Claude Academy like that?**

No, it is much shorter. "AI Fluency for pK-12 Train the Trainer" on Claude Academy has 4 lessons and takes about 45 minutes. In that time it prepares pK–12 educators to lead AI fluency training for colleagues and equips them with a ready-to-run workshop kit based on the 4D Framework. For comparison, "AI Fluency for pK–12 educators," also in the Claude for K-12 collection, is the longer course at about 3 hours, with 10 lessons and 1 quiz.